While adapting an agent that writes contract data to spreadsheet files, a developer notices stray apostrophes at the start of some cells and considers removing the step that adds them.

She should leave it in. In the `diligence-grid` template in anthropics/claude-for-legal, those apostrophes are the CSV formula-injection defense, which the README calls "mandatory, not optional." Formula injection happens when text in a cell is executed by a spreadsheet program as a formula, and counterparty-uploaded documents are untrusted input that can carry such text.

The `grid-writer` worker checks the first character of every cell it writes, covering values, verbatim quotes, locations, document names and column labels. It compares that character against `=`, `+`, `-`, `@`, tab and carriage return. Any cell that matches is prefixed with a single apostrophe before it lands in the CSV.